**Q: How does the commercial-legal cold-start-interview skill decide whether to start, resume or skip?**

The skill, in anthropics/claude-for-legal, has Claude read the practice profile at `~/.claude/plugins/config/claude-for-legal/commercial-legal/CLAUDE.md` and act on its state. If the file does not exist, the interview starts. If it contains `<!-- SETUP PAUSED AT: -->`, Claude is told to greet the user and offer to resume from that section. `[PLACEHOLDER]` or `[Your Company Name]` markers with no pause comment mean the template was never completed, so the offer is to start fresh or resume where the placeholders begin. A populated file, with no placeholders and no pause comment, counts as already configured, and the interview is skipped unless `--redo` or `--side <sales|purchasing>` is passed.